Claude Desktop 20.3155.0 is the first version that runs tasks on devices that can't run Claude's virtual machine, apart from Windows devices where the problem shows only when the virtual machine fails to start. In earlier versions of Claude Desktop on third-party (3P), no tasks run there, and with Unified Claude on, a message sent from the home screen starts a Chat conversation. After the update, a user's existing scheduled tasks start at their next scheduled time. The app skips runs missed before the update and turns off a one-time task whose time has passed.